**How to build a shared NDA playbook project in Claude**

A Claude project stores files and instructions that each chat started in it will use. For a legal team, the playbook goes in once, and later NDA chats begin from it. The same pattern suits another agreement type, one matter, or a policy area such as privacy.

1. Open Projects and click New project.
2. Give it a name, such as "NDA playbook." If a Project coordinator switch appears, leave it off so that you can share the project with your team. Click Create project.
3. Add your playbook, form NDA, and fallback clauses, or the closest files you have.
4. Write the project instructions, changing the details of this example to match your team:

```
We sign as the receiving party unless I say otherwise. Review only against
the positions in nda-playbook-v3.docx, and read the whole agreement,
schedules included, before you report anything.

If the agreement refers to a document you can't open, name it. Do not state
a legal conclusion the playbook doesn't support.
```

5. Start future NDA review chats inside this project.

**Sharing it.** On Team and Enterprise plans, you can share the project with the other reviewers so that the whole group works from one set of files. Two cautions apply. Reserve Can edit for the people who maintain the playbook, because an editor can also change who has access. And keep counterparty drafts out of the project files: anyone the project is shared with can open those files, so each draft belongs as an attachment to its own chat.